With `inference.provider` left at its default, `anthropic`, or set to `bedrock`, a self-hosted Claude Managed Agents server looks models up in the provider's own model list. That lookup is why a model newer than the server's release usually works without extra configuration on the Claude API or Amazon Bedrock. The word "usually" matters: if the server hasn't found the model, saving an agent that names it fails with `model is not supported`.